Projection from billing texture is how a model × effort search estimates the cost of a Claude cell it has not yet run, a cell being one model tier at one effort level. The calculation multiplies the tier's token prices by a measured token profile, and that profile must be matched to the candidate's own effort. A low-effort candidate is therefore projected from the banked profile of a low-effort cell. Priors alone are never used as the basis.